Up to 45 minutes is how long Claude Code began waiting for a long-running cloud review in release 2.1.260, which is 15 minutes more than the earlier 30. The longer wait covers the slash command `/ultrareview` and the command-line form `claude ultrareview` alike.